**Q: What happens if a worker I list in Claude Managed Agents is a team lead in its own right? I figured the platform would just ignore its team and treat it as a plain worker.**

It won't ignore it. Multiagent sessions (beta) allow one level of delegation: a coordinator hands work to the agents on its roster, and those agents have no rosters of their own. The platform enforces the rule instead of silently flattening the hierarchy. If a rostered agent has `multiagent` set, the coordinator's `agents.create()` or `agents.update()` call fails with a validation error.

The form of the worker's block makes no difference: `multiagent_20261001` and the older `coordinator` type both trigger the failure. Every agent you roster needs to be one without `multiagent` set.